**Resuming a stopped turn in the Anthropic PHP SDK**

A PHP developer who wants a stopped turn picked up again got two new tools on 2026-12-22, when the Anthropic PHP SDK released version 1.25.0. With threads, a turn can be resumed from its token. For resuming stopped turns at the middleware layer, the release supplied a dedicated class, which carries the Beta prefix in its name: `BetaAutoResumeMiddleware`.